A cleanup job at a chess coaching app is supposed to remove an old trace collector from the team's Claude setup. It authenticates with an Admin API key. It can still see the collector and test it, but it can no longer delete it.

From December 9, 2026, API keys from the Claude Console, including Admin API keys, could only view and test telemetry destinations. Adding, changing, disabling, or deleting one requires a different route:

- the Claude Console,
- an admin sign-in to the `ant` CLI, or
- a service account's `org:admin` token.

For an unattended job, the service account's `org:admin` token is the route to use. With a sign-in or a token, `ANTHROPIC_API_KEY` must be left unset, so the developer also removes that variable from the job's environment.